A platform administrator keeps shell command hooks in each repository's `.claude/settings.json`. They ran in every team's agent until one developer explicitly chose which configuration his app reads, and in his app they went silent.

In the Claude Agent SDK, the settings files that an application loads depend on `setting_sources` in Python or `settingSources` in TypeScript. Default `query()` options load shell command hooks from settings files. Once the option is set, it must include the source that holds the hooks. The `"project"` source loads `.claude/settings.json`, including its hooks.

Python:

```python
options = ClaudeAgentOptions(
    setting_sources=["project"],
)
```

TypeScript:

```typescript
const options = {
  settingSources: ["project" as const]
};
```

The administrator asks the developer to add `"project"` to his list, which brings the repository's hooks back into that app.